**Two Paths From the Same Starting Point: Audit First or Climb First**

Consider a hypothetical ticket-routing eval for a Claude API application. Unknown to its owners, an export step repeated a block of billing tickets several times and cut off the longest prompts. Two engineers each set out to hillclimb on it, meaning they will revise a prompt round after round and keep whatever scores higher.

*Path A: climb first.* Dario starts round 1 immediately. A revision that favors the billing label jumps in score, so he keeps it and builds the next rounds on it. The numbers look decisive, but they reflect the repeated tickets. A broken eval misdirects a single comparison, and a hillclimb multiplies that misdirection, so what Dario has improved is an artifact. The sudden jump was itself a warning, since the most surprising eval results usually prove to be eval bugs rather than facts about the model.

*Path B: audit first.* Mei runs the eval health checklist before round 1. One of its early steps is a short script that loads every case. The duplicate rate is high, one category dominates, and the prompt lengths stop abruptly at a single value. Such a script is cheap, leaves no row unexamined, and finds duplicates, skew, truncation and broken rows however large the set is. She fixes the export before spending anything on rounds.

*What separates them.* A ranking of models, prompts or configurations means something only when the eval is sound. The checklist is therefore run at two points, before the first full paid pass and before round 1 of a hillclimb, where an hour of auditing routinely saves days of chasing phantom differences.